**Q: After moving Claude Managed Agents sandboxes on GKE to `v1beta1`, could we end up with leftover volumes?**

Yes, if you skip the third migration step. The PVCs, Secrets, pods and Services that existing sandboxes own still name their owner with `agents.x-k8s.io/v1alpha1`. Once `v1alpha1` is gone, which happens at GKE 1.37.2-gke.1325000, Kubernetes leaves a volume or a Secret behind when it deletes the sandbox. Point those owner references at `agents.x-k8s.io/v1beta1` in the `cma-sandboxes` release's namespace, here `cma`:

```sh
for object in $(kubectl -n cma get pvc,secrets,pods,services -o jsonpath='{range .items[?(@.metadata.ownerReferences[0].apiVersion=="agents.x-k8s.io/v1alpha1")]}{.kind}/{.metadata.name} {end}'); do
  kubectl -n cma patch "$object" --type=json -p '[{"op":"replace","path":"/metadata/ownerReferences/0/apiVersion","value":"agents.x-k8s.io/v1beta1"}]'
done
```

It follows upgrading the release (step 1) and storing all Agent Sandbox objects as `v1beta1` (step 2).